**I want to give my Bedrock agent one more skills folder. Can I just send the new one and have it appended?**

No, it won't be appended. In the Update Agent endpoint of Claude Managed Agents on Amazon Bedrock (beta), `skills` is an array of folders of skills, and it's a full replacement. Whatever list you send becomes the whole list, so include the existing folders along with the new one. The maximum is 20 entries.

In a returned agent object, a skills entry looks like this:

```json
"skills": [
  {"path": "/workspace/skills", "type": "sandbox_path"}
]
```

When an update has nothing to do with skills, omit the field and the current folders are preserved. Sending an empty array or null clears them all.